**Is the newest version of a Claude Enterprise plugin the one being served?**

To learn whether members receive a plugin's newest version, compare the two `pluginver_` values on its Plugins API object. The newest version appears in `latest_version_id`, while the version members get appears in `served_version_id`. Whether the plugin has been pinned is a separate question: a value of `false` means not yet, `true` holds once pinning has happened, and the field is `served_version_pinned`. The remaining prefixes belong to other fields, with `plugin_` marking the plugin's `id` and `marketplace_` marking its `marketplace_id`.